**Q: Only one of the models in my session is a custom ID. Surely a budget still works on self-hosted Claude Managed Agents if the rest have list prices?**

It doesn't if the custom one has no price. You can't give a session a budget when any of its models lacks one. An ID that you added or mapped needs its own entry under `pricing.models` unless it starts with a known model's ID. For a model called `acme-sonnet`, this supplies the price:

```yaml
pricing:
  models:
    acme-sonnet:
      input: "3"
      output: "15"
```

Both figures are US dollars per million tokens, written in quotes. The entry goes in the settings file, since `pricing.models` has no environment variable, and the models that you omit keep their default prices. Restart the servers to apply it.